# How to set up Claude Cowork on the desktop and delegate a first task

Claude Cowork requires a paid Claude plan. These steps use the Claude desktop app.

1. **Install the app.** Download the Claude desktop app from claude.com/download, open it, and sign in.
2. **Add a folder.** From the message box, add a folder on your computer. No other setup choice matters as much for a new task. Claude reads every file inside, whether Word docs, Excel files, PDFs, PowerPoints or something else, and it saves finished outputs back to that location.
3. **Keep the folder narrow.** Choose one that covers a single project or stream of work, not your whole documents folder. It should hold the context for the job: source materials, relevant documents and templates.
4. **Use real work.** A client account or a deliverable in progress is a good choice. If you would rather not point Claude at the live folder yet, copy its contents into a new folder and add that one. Avoid toy files, because Cowork is only as useful as the context it has.
5. **Connect one app.** A connector links Claude to an app where your work happens. Start with the one that holds most of your work context.
6. **Ask for a brief.** For example:

```
Take a look at everything in this folder and write me a brief on what
you've learned: what's in the folder, how the documents relate to one
another, and any surprising insights.
```

7. **Check the result.** Compare the brief with what you already know. Note what Claude caught that you might have missed, what it missed or got wrong, and what surprised you.